`videosdk-windows-dotnet-quickstart` is the project layout shown in the Zoom plugin's guide "SDK Wrappers and GUI Integration" (Anthropic's knowledge-work-plugins repository). Its root holds the Visual Studio solution `ZoomVideoSDK.CSharp.sln` and `config.json` for runtime configuration. `ZoomVideoSDK.Wrapper` is the C++/CLI project, with `ZoomSDKManager.h` and `ZoomSDKManager.cpp`. `ZoomVideoSDK.WinForms` is a C# WinForms app containing `MainForm.cs` and `ZoomSDKInterop.cs`, and `ZoomVideoSDK.WPF` is a C# WPF app containing `MainWindow.xaml` and `MainWindow.xaml.cs`.